**A colleague told me OpenSEO for Claude has nine separate Google Analytics tools. True?**

That count is correct. The OpenSEO plugin, a search engine optimization (SEO) plugin in the Claude marketplace, lists these nine Google Analytics tools:

- `get_google_analytics_audience_breakdown`
- `get_google_analytics_ecommerce_performance`
- `get_google_analytics_key_events`
- `get_google_analytics_measurement_health`
- `get_google_analytics_organic_landing_pages`
- `get_google_analytics_organic_overview`
- `get_google_analytics_page_performance`
- `get_google_analytics_site_search`
- `get_google_analytics_traffic_acquisition`

All nine share the `get_google_analytics_` prefix, and two of them, `get_google_analytics_organic_landing_pages` and `get_google_analytics_organic_overview`, carry "organic" in their names. OpenSEO's listing also names Google Analytics, along with Google Search Console, among the popular integrations that the plugin connects with.